**Why requests fail under a named profile**

On a new laptop, a developer of a wedding seating planner copies over her scripts, and the `ant` CLI commands that include `--profile other-ws` fail, although her API key is exported.

With the latest version of `ant`, and no key or token piped to the command, API requests made with `--profile` fail in two cases:

- The named profile doesn't exist.
- The profile is signed out and holds no federation settings.

The exported key doesn't help, because `--profile` requests ignore `ANTHROPIC_API_KEY` and `ANTHROPIC_AUTH_TOKEN`. Naming a nonexistent profile through `ANTHROPIC_PROFILE` also makes requests fail, with one exception: they don't fail for that reason if either of those variables is set.

She can check which profiles exist, then sign in, which creates a missing profile and makes it active:

```bash
ant profile list
ant auth login --profile other-ws
```